**Why a `localhost` URL works in Claude Code but not on claude.ai**

An MCP server at `http://localhost:3000/mcp` can answer Claude Code yet stay out of reach when the same address is entered on claude.ai. The difference is the origin of the connection. Claude Code runs beside the server on one machine. On claude.ai, Claude reaches the server over the internet from Anthropic's infrastructure, which has no route to your `localhost`. That is how adding a connector by URL behaves, and it applies equally in Cowork and in the Claude desktop and mobile apps.